The deck-refresh skill in Anthropic's anthropics/financial-services repository lays out four phases for updating a presentation's numbers. Phase 1 is to get the data. Phase 2 is to read everything and find everything. Phase 3 is to present the plan and get approval. Phase 4 is to execute, preserve and report. The third phase works as an approval gate, and the skill's instruction to Claude on that point is direct: "Don't edit until the user has seen the plan."